A developer of a CI failure-analysis agent tucks a reminder sentence into the same message as the test output, worried that two user messages in a row would be invalid. The reminder asks the executor model to use the advisor tool, a beta feature of the Claude Messages API (header `advisor-tool-2026-03-01`) through which it consults a stronger advisor model.

Consecutive user messages are valid. Append the reminder, called the nudge, as its own user message after the tool results rather than as a sibling block in that message. In Python:

```python
messages.append({"role": "user", "content": results})     # tool_result blocks
messages.append({"role": "user", "content": NUDGE_TEXT})  # the reminder string
```

In Anthropic's testing on Claude Haiku 4.5 and Sonnet executors, consecutive messages behaved equivalently to a sibling block. The separate message also keeps the reminder clearly distinct from tool output such as the test logs.